The working folder is where Claude Cowork finds the material for a /manager-review skill. It is a single folder on your machine, such as People/perf-cycle, holding the performance framework, the rating definitions, the review template and the cycle instructions sent to managers. After dragging those files in, you give Claude access to the folder in the Claude desktop app. Claude reads from it to build the skill and writes the skill file back to the same place.